A copyright specialist at a music label sends removal requests every week and knows the warnings by heart. On her twelfth draft of the day she wonders whether the confirmation step can be skipped for routine cases.

The takedown skill in the ip-legal plugin of Anthropic's claude-for-legal repository lists bypassing the gate among the things it does not do. The gate is a prominent warning and confirmation checklist that runs before any final output is written, and it runs every time in both drafting modes:

```
/ip-legal:takedown --send
/ip-legal:takedown --counter
```

In `--send`, which drafts a §512(c)(3) DMCA takedown notice, the gate concerns perjury and §512(f) liability. In `--counter`, which drafts a §512(g)(3) counter-notice, it concerns the perjury statement and the consent to federal jurisdiction. Her twelfth notice passes through the same gate as her first.